Nothing can be attached in the Claude Console until the key exists in your own key management service and Anthropic knows about it. A team on AWS KMS follows the AWS KMS guide for this, while teams on Azure Key Vault or Google Cloud KMS follow the guide for their service. On Claude Platform this is the create-and-register stage for a customer-managed key (CMEK), the encryption key that your organization holds, and it comes before the attach stage.